InvokeModel is the Amazon Bedrock API through which two Claude betas are offered on the `bedrock-runtime` endpoint. Compaction on demand, which summarizes a conversation, is in beta on supported models and must be called through InvokeModel, not the Converse API. Resumable Messages is also in beta through InvokeModel. This API reads beta names from the `anthropic_beta` array in the request body, not from a header.